A freelance designer keeps her website files in `~/Desktop` on a Mac. Claude Code would not start in that folder and reported `EPERM`. She tried listing the files, then tried again with `sudo`, and both attempts printed `Operation not permitted`.

That pattern points at macOS. When Claude Code reports `EPERM` for a working directory in `~/Desktop`, `~/Documents`, `~/Downloads` or iCloud Drive, it usually means macOS is blocking the terminal app from the folder. Other commands that read the folder fail the same way, which makes `ls` a quick test:

```bash
ls
sudo ls
```

If both report `Operation not permitted`, the terminal app is what needs attention. Quitting it with Cmd+Q and reopening it is the first step, and the folder can be turned on for the app under System Settings > Privacy & Security > Files and Folders.